Amara, a data engineer, wants Claude to call her Python function that returns the current date and time. The function takes a formatting string, and so far she has explained that string only in a code comment.

The explanation belongs in `input_schema`, the part of a Claude tool specification that describes a function's parameters. It uses standard JSON Schema format, and each argument gets type information plus a detailed description. For her function, the entry looks like this:

```python
"input_schema": {
    "type": "object",
    "properties": {
        "date_format": {
            "type": "string",
            "description": "A string specifying the format of the returned datetime. Uses Python's strftime format codes.",
            "default": "%Y-%m-%d %H:%M:%S"
        }
    },
    "required": []
}
```

Here `"type": "string"` supplies the type. The argument's `description` tells Claude that the value follows Python's strftime format codes, which is the detail Amara had left in her comment.